**Step 4 of the research agent: configuring subagents**

"Configure subagents" is the fourth step of the research agent example in Anthropic's "Skills explained" guide (March 5, 2026), and it is labeled Claude Code/SDK only. Subagents are self-contained agents with their own context and tool permissions. Both sample definitions share one layout: a name, a description of what the subagent does and when to use it, a tools list, a `---` separator, and then the role instructions. The first sample opens like this:

```
name: market-researcher
description: Research market trends, industry reports, and competitive landscape data. Use proactively for competitive analysis.
tools: Read, Grep, Web-search
---
You are a market research analyst specializing in competitive intelligence.
```